A data scientist tries to open a coding session on her team's Linux GPU server from the desktop app. It doesn't start, and she sees a card in this form:

```
Your organization's launcher on <host> didn't start Claude Code during setup
```

The card comes from the version check in Claude Desktop on 3P. On an SSH host, Claude Desktop's remote server runs the corporate launcher, the organization's program that starts Claude Code, with the engine's path and `--version`. Unless that run ends with status 0 inside the time limit, the Code session doesn't start. The card appears when the run failed before the limit.

Whoever maintains the launcher should make it run that path with `--version`, exit with Claude Code's status, and tolerate missing session variables such as `ANTHROPIC_BASE_URL`, which this run doesn't receive.